A profile can either beat or lose to the Workload Identity Federation environment variables, such as `ANTHROPIC_FEDERATION_RULE_ID`, depending on how it was selected. One that is merely the implicit active profile ranks fifth and last, so the Anthropic SDK uses it for the Claude API only after every other source comes up empty. The federation variables rank fourth. For a profile to take third place and win over them, name it explicitly in `ANTHROPIC_PROFILE`.